Sofia, an Owner at an accounting firm on Claude Team, wants to pause the small apps her staff installed from their Claude artifacts while she reviews them. She worries that everyone will have to reinstall and grant permissions again afterward. They won't.

Installing artifacts as apps is a beta feature, controlled through organization settings on Team and Enterprise plans and through device policy (MDM). When an admin turns one of its settings off, apps that are open close and the programs they started stop, apart from some documented exceptions. Sofia should warn staff about that interruption. The installed apps stay, and so do the permissions people gave them. Both work again if she turns the setting back on.